**Dropping a header from an Anthropic Python SDK request**

To stop a request from carrying a header such as `x-stainless-timeout`, version 1 of the Anthropic Python SDK does not require copying its exact capitalisation. Name the header in any casing in `extra_headers` and give it the value `omit`. Earlier versions were sensitive to casing here, so `X-Stainless-Timeout` failed to remove `x-stainless-timeout` and it went out anyway.

```python
from anthropic import omit

client.messages.create(..., extra_headers={"X-Stainless-Timeout": omit})
```